# Deciding whether to use launch-your-agent

The repository `anthropics/launch-your-agent` contains a Claude Code skill for building on Claude Managed Agents (CMA). Five questions help settle whether it suits a given project.

**Are you a technical founder with something to build on CMA?** That is who the skill is for. The thing built can be whatever you want; an internal worker, a part of your product and a customer-facing agent are the README's examples.

**Do you want each step explained?** The skill is educational. It takes you through composing managed-agent primitives, meaning CMA's building blocks, to solve your problem. Those explanations make it more token-intensive than a purpose-built agent would be, so weigh what you will learn against the added token use.

**Do you need a maintained project?** This one is a reference implementation, released under the Apache 2.0 license. It is not maintained, and it is not accepting contributions.

**Are you after the authoritative description of the API?** The README points elsewhere for that. It names the CMA documentation as the source of truth for the API, at https://platform.claude.com/docs/en/managed-agents/overview.

**Can you meet the prerequisites?** There are two. The first is Claude Code, installed and signed in. The second is an Anthropic API key belonging to your own account, which you create partway through the flow at platform.claude.com → API keys. It is stored in a local `.env` file and is never put into the chat. On spending, the README's statement is that runs cost cents.